**Summing `gen_ai.usage.*` for Claude Messages API requests**

The `anthropic.model_request` span, one per model run inside the Claude API, carries `gen_ai.usage.*` token attributes. That same usage is also reported by its parent SERVER span from the API and by the Claude SDK's CLIENT span above that. Pick one level per request: total the SERVER spans or total their `anthropic.model_request` children, never both, and never add either to the CLIENT span. Include `anthropic.compaction` spans, emitted when context compaction ran, if any exist. These OpenTelemetry spans are in beta, and the API's spans need a Console telemetry destination on the Claude API.